**Old beta Skills accessors that went away in Anthropic Java SDK 2.59.0**

Java code that read a beta Skill's title with `displayTitle()` or its newest version with `latestVersion()` needed edits after the release of 2026-08-27. Code that checked for further results with `hasMore()` was affected too, since neither `SkillListPageResponse` nor `VersionListPageResponse` kept that method. For the title, both `BetaSkill` and `SkillCreateParams` moved to `displayName()`. For the newest version, `BetaSkill` moved to `latestVersionId()`.

```java
// displayTitle()  -> displayName()      on BetaSkill and SkillCreateParams
// latestVersion() -> latestVersionId()  on BetaSkill
```